**I've been writing plugin commands for a while and am now adding an agent. I assume it needs the same pre-allowed list of MCP tools that a command has?**

It doesn't, according to the tool-usage reference in the plugin-dev toolkit's mcp-integration skill. That guide says Claude Code plugin agents have broader tool access than commands. An agent can use MCP (Model Context Protocol) tools autonomously, with no pre-allowed list, and can use any tool Claude determines is necessary. The guide still asks that an agent document which tools it typically uses. Its example agent, `asana-status-updater`, has no `allowed-tools` field; it names `mcp__plugin_asana_asana__asana_search_tasks` and `mcp__plugin_asana_asana__asana_create_comment` in its process steps and states that it can reach all Asana MCP tools without pre-approval.